The "people" item in the readiness checkpoint of Anthropic's forward deployed engineering (FDE) agent playbook lists who a build needs. It calls for a business DRI (directly responsible individual) with the authority to settle disputed cases, subject matter experts (SMEs) with dedicated weekly time for review, an engineer who can build and deploy the connectors, and an executive sponsor who can unblock. It also requires teams that are ready to adopt the new ways of working, because even a strong agent will have little impact if the organization is not ready to change.